# Troubleshooting an MCP client that uses OAuth Client Credentials

This entry applies to Model Context Protocol (MCP) clients that authenticate without a user through the OAuth Client Credentials extension. Each check compares the client's behavior with what the extension requires.

**The worker connects at first and loses access later.** Look at token lifetime. Client credentials tokens typically expire sooner than user-delegated tokens, so the client must have refresh logic that gets a new token from the authorization server before the current one expires.

**The client never gets access to the MCP server.** Confirm the order of operations. The client must request an access token from the authorization server, using the client credentials grant, before it connects to the MCP server. Then confirm that the token travels in the HTTP header in this form:

```
Authorization: Bearer <access_token>
```

**No token comes back for a JWT assertion.** A JWT assertion is a token the client signs to prove its identity. Inspect its `aud` claim, which must contain exactly one value: the issuer identifier of the authorization server, found as `issuer` in that server's metadata. Code written to RFC 7523 may put the token endpoint URL there, since that RFC allowed it, but RFC 10070 disallows that value.

**Requests do not declare the extension.** Support is declared in per-request capabilities. Check that the JSON-RPC request's `params._meta` object contains this entry:

```jsonc
"io.modelcontextprotocol/clientCapabilities": {
  "extensions": {
    "io.modelcontextprotocol/oauth-client-credentials": {},
  },
},
```

The extension's identifier is the key inside `extensions`, and its value is an empty object.